"What did the agent actually do, and what was someone asking Claude before that?" A head of security at an engineering consultancy hears this after every odd event, and answering it means messaging the people involved. Forever uses the Claude Compliance API to bring Claude Enterprise conversations and activity logs into its record of agent activity. Security teams get visibility into what Claude agents and chats are doing, so they can apply their security standards and investigate risky actions.

The Compliance API, which exposes Claude data to security platforms, has to be switched on by the organization's Primary Owner at Organization settings > API. On that page, the Primary Owner can create an access key covering every linked organization, while Owners can create keys limited to their own. The consultancy then connects its Claude Enterprise organization to Forever.